Investigating a suspicious session, auditing AI usage for compliance, hunting shadow AI, and building an adoption report are four tasks that one Claude marketplace listing presents as uses of its plugin. The listing belongs to Origin, whose stated aim is to show from within Claude what AI agents are doing across a fleet of endpoints.